**Updating an external key on Claude Platform on AWS: same curl command?**

*We use Claude Platform on AWS. I expected to reuse the `api.anthropic.com` call with my bearer token to update an external key. Does the request differ?*

It differs in host and authentication. On Claude Platform on AWS, the Update External Key request goes to a regional `aws-external-anthropic` host, is signed with `--aws-sigv4` using your AWS credentials, and includes a session token header and a workspace ID header:

```bash
curl https://aws-external-anthropic.$AWS_REGION.api.aws/v1/organizations/external_keys/$EXTERNAL_KEY_ID \
    -H 'Content-Type: application/json' \
    -H 'anthropic-version: 2026-10-21' \
    --aws-sigv4 "aws:amz:$AWS_REGION:aws-external-anthropic" \
    --user "$AWS_ACCESS_KEY_ID:$AWS_SECRET_ACCESS_KEY" \
    -H "x-amz-security-token: $AWS_SESSION_TOKEN" \
    -H "anthropic-workspace-id: $ANTHROPIC_AWS_WORKSPACE_ID" \
    -d '{}'
```

Put the fields you want to change in the JSON body; omitted ones stay unchanged. Once a workspace references the config, `geo` and `provider_config` are locked.